Priya, a platform engineer at a logistics company, maintains a Go tool that builds raw HTTP requests by hand whenever her Anthropic organization's federation setup needs a new rule. She wants typed calls instead.

The Anthropic Go SDK (anthropic-sdk-go) groups these operations under `client.Organization.Federation.Rules`, which manages an organization's federation rules through five methods: `New`, `Get`, `Update`, `List` and `Archive`. For creating a rule she needs `New`. It takes a `context.Context` and a body of type `anthropic.OrganizationFederationRuleNewParams`, sends POST /v1/organizations/federation_rules, and returns a `*anthropic.FederationRule` along with an error.

```go
// client is the SDK client; body is an anthropic.OrganizationFederationRuleNewParams
rule, err := client.Organization.Federation.Rules.New(ctx, body)
if err != nil {
	return err
}
// rule is *anthropic.FederationRule
```

That one call replaces her hand-assembled URL and response decoding.